**The `status` field of `BetaUserProfileEfsProgram`**

`status` on `BetaUserProfileEfsProgram`, in Anthropic's beta User Profiles API, is Anthropic's decision on the entity that a user profile represents, with respect to Enterprise Frontier Safeguards.

```
status: BetaUserProfileProgramStatus
```

It reads `pending` while the decision is awaited, `active` once Anthropic has approved the entity for the program, and `rejected` once Anthropic has declined or has removed the entity from the program. An `active` status does not mean that any one feature is approved, so the caller must read the needed feature in `features`.